**Agency dev here. Each client run should start from a different visual concept, and I can't write a full spec for every brief. Options on Claude Opus 4.8?**

Have the model pitch directions first and build second:

```text
Before building, propose 4 distinct visual directions tailored to this brief (each as: bg hex / accent hex / typeface — one-line rationale). Ask the user to pick one, then implement only that direction.
```

Each of the four proposals arrives as a background hex, an accent hex and a typeface, with one line of reasoning. The user chooses, and Claude Opus 4.8 implements that direction alone. This breaks the model's persistent default style and gives users control. It is also the approach to use if you previously relied on `temperature` for design variety, since it produces meaningfully different directions across runs.